**Aren't the request settings locked in after I construct the Go tool runner?**

*I passed `BetaToolRunnerParams` to `NewToolRunner` once and figured that was my only chance to shape the requests.*

They aren't locked. The beta tool runner in Anthropic's Go SDK, which automates the tool use loop for the Claude API, has a public field named `Params`. Your code can use it to adjust the next request while a run is underway.

The field is useful when you step through the run yourself. Drive the runner with `NextMessage()` for step-by-step control or with the `All()` iterator, read the message that came back, and then make your change through `Params` so that the following request reflects it. There is no need to move to a hand-written loop just for this.